# How to recover from errors while setting up a Google Cloud Storage bucket by API

These steps apply to customer-owned storage on Google Cloud Storage with Enterprise Frontier Safeguards (EFS, in beta). External Storage is the Admin API's record of your bucket.

1. **If every request fails, check the basics.** Your organization needs access to EFS, each request needs the beta header, and an access token needs the `org:admin` scope. An attach or detach request without the header reports that `inference_data_privacy` isn't a valid field. Contact your Anthropic account team if you see that with access and the header in place.
2. **If activate returns `storage_verification_failed`,** act on each `message` in `error.details.failed_checks`. After applying the setup again, give it 10 minutes before you resend. A `message` may tell you to create new External Storage, and then you activate that one, not the original.
3. **If activate returns no `error.details.error_code`,** go by status. A 400 means that Anthropic refused the region, project number or bucket name, and `message` explains the fix. A 503 means that the check couldn't run: retry in a few minutes, and tell the account team if it repeats.
4. **If attach refuses the bucket in `transcripts_storage`,** you get a 400, and a failed check leaves everything as it was, including a `safeguards_storage` in the same request. Choose by the error:
   - One failed check named `transcripts_support` under `storage_verification_failed`: do what its `message` says and resend. (For Amazon S3 buckets, resending doesn't help with this check.)
   - `already_registered`, or an error that storage can't be attached for transcripts yet: contact the account team.
   - Any other check: fix what `message` describes and resend.